An IT administrator at a game studio keeps an inventory of every integration the staff use. A designer has asked to link Claude to the studio's experimentation platform, and the administrator needs a full count of its tools, with names, for her records.

The Statsig connector for Claude lists 18 tools. Nine are the create, read and update tools for gates, experiments, and dynamic configs, such as `gate_read` and `experiment_update`. The other nine are:

```
api_read
api_write
api_destructive
discover_tools
fetch
search
get_context
log_read
metric_read
```

She should record 18 as the listed total, since what the designer actually gets depends on his access and the Statsig project's configuration. Seeing `api_write` and `api_destructive`, she can also note that project permissions and review requirements apply, and that updates and sensitive operations require confirmation.